**Q: I keep the books for a handful of clients and run two small businesses myself. My understanding is that the Kick plugin for Claude is meant to handle more than one set of books. Is that correct, and what does it let me do?**

That matches what Kick's listing in the Claude marketplace says. According to the listing, connecting to Kick, an accounting ledger, lets you do four things "across all your businesses or clients":

- categorize your transactions
- reconcile your books
- post journal entries
- run custom reports

So the stated scope covers both an owner with several businesses and someone who works on behalf of clients.